# Decision Guide: What Happens If a Java Request Omits or Disables Thinking?

Recent Claude models treat a missing `.thinking(...)` call differently, and they differ again on `ThinkingConfigDisabled`, the Claude Java SDK type that asks for no thinking. Effort, mentioned below, is the level set through `OutputConfig`. Adaptive thinking (`ThinkingConfigAdaptive`) is the mode in which Claude chooses when and how much to think.

| Model | `.thinking(...)` left out | `ThinkingConfigDisabled` | Default effort |
|---|---|---|---|
| Claude Opus 5.6, Claude Sonnet 5.6, Claude Opus 5.5 | Adaptive thinking runs | 400 at any effort | `medium` |
| Claude Opus 5 | Adaptive thinking runs | Accepted up to `HIGH`; 400 with `XHIGH` or `MAX` | `high` |

**You want less thinking on Opus 5.6, Sonnet 5.6 or Opus 5.5.** Thinking cannot be switched off on these three, and a thinking budget is rejected with a 400 as well. Depth follows effort, so pick a lower level:

```java
.outputConfig(OutputConfig.builder()
    .effort(OutputConfig.Effort.LOW)
    .build())
```

**You want no thinking on Claude Opus 5.** Send `ThinkingConfigDisabled` explicitly, since thinking is on unless you say otherwise, and keep effort at `HIGH` or below.

**You want thinking on Opus 4.8 or Opus 4.7.** Send `.thinking(ThinkingConfigAdaptive.builder().build())`. These two models do not think when the call is absent, which is the opposite of Claude Opus 5.

**You want adaptive thinking on Opus 5, Opus 5.5, Opus 5.6 or Sonnet 5.6.** Either omit the call or pass `ThinkingConfigAdaptive`; the two requests are equivalent on those models.